A key-by-key JSON specification is a prompt pattern for Claude that names each key and follows it with the allowed values or the type. This `User` instruction for customer feedback uses it:

```text
You're a Customer Insights AI. Analyze this feedback and output in JSON format with keys: "sentiment" (positive/negative/neutral), "key_issues" (list), and "action_items" (list of dicts with "team" and "task").
```

Here "sentiment" gets three permitted values, "key_issues" gets a type, and "action_items" gets a type plus its inner keys.